Creating a customer's external key without naming that customer's user profile is a mistake that can't be fixed on the key itself. The profile cannot be added afterward, and the unbound key will not attach to any Workspace that has a user profile. Your organization's own key is the only case where leaving the binding out is right. In the Anthropic Terraform provider, the field concerned is `user_profile_id` on `anthropic_external_key`.